Organizations that distribute a Google credentials file to devices need that file present at the configured path; when the connection is set in the Enterprise Admin Console, the path must exist on every device. This applies to Claude Desktop on 3P with Claude Models on Google Cloud (Anthropic managed), the Anthropic-run Claude API billed through Google Cloud. Confirming that the file is really at that location on the device is the check for any error message that names the credentials file.